**Comparing the two data types in the Claude Compliance API**

The Claude Compliance API powers Claude's integrations with security and compliance tools. Enterprise security and compliance teams use it for programmatic access to two kinds of data, conversation content and activity events. The two differ in which products they cover, what they contain and what they are for.

| | Conversation content | Activity events |
|---|---|---|
| Product coverage | Claude Enterprise | Both Claude Enterprise and the Claude Platform |
| Contents | Includes chats, uploaded files and projects | User logins, admin actions and configuration changes |
| Purpose | Applying existing security, monitoring and DLP policies to Claude | A unified view of how Claude is used across the organization |

**Conversation content.** This data comes from Claude Enterprise. With access to chats, uploaded files and projects, admin teams can apply to Claude the security, monitoring and DLP (data loss prevention) policies that they already use for other workplace applications.

**Activity events.** This data reaches across two products, since it is drawn from the Claude Platform as well as from Claude Enterprise. Security teams see user logins, admin actions and configuration changes, and together these give them one view of Claude usage across the organization.

**Sorting an item into its type.** A file uploaded in Claude Enterprise counts as conversation content, and so does a project. A user login is an activity event. A configuration change on the Claude Platform is also an activity event, because that data type spans both products, whereas Anthropic describes conversation content as coming from Claude Enterprise.